The owner of a small web agency approved a domain purchase that her agent requested, and then the agency's server restarted before buying it. Now the request still looks unapproved, and the app is about to show her the same prompt again.

That second prompt is unnecessary. In Claude Managed Agents sessions with async tools (beta, header `managed-agents-2026-04-01`), a custom tool call that the client already allowed still shows `ask` in `evaluated_permission`. The value alone doesn't mean that approval is missing. While answering leftover calls after a reconnect, the app first checks its record of started calls, since a recorded call must not be started again. If the purchase was allowed but never started, the app runs it and returns a custom tool result, sending no further confirmation.